**A leftover line in a shared setup script**

Kwame inherits the shell script that his data team uses to prepare machines for Claude Code. While moving everyone to a version newer than v2.1.283, he checks each exported variable and reaches a line about worker check-ins that a former colleague added:

```bash
export CLAUDE_CODE_AUTO_BACKGROUND_WORKER_CHECKIN_SECONDS="120"
```

That line is out of date. `CLAUDE_CODE_AUTO_BACKGROUND_WORKER_CHECKIN_SECONDS` was removed from Claude Code in v2.1.283, and the variable to use instead is `CLAUDE_CODE_WORKER_CHECKIN_SCHEDULE`. Kwame deletes the old export and configures the replacement variable for machines on v2.1.283 or later.

He also looks under the `env` key of the team's `settings.json` files. Removing a variable from a settings file doesn't unset it in a running session; the removal takes effect the next time `claude` is launched.